**Disable for me and Uninstall for everyone in Claude Code**

**Disable for me** and **Uninstall for everyone** are the two choices Claude Code offers when you uninstall a plugin that the repository's `.claude/settings.json` enables. The question comes up whether you start from the **Installed** tab of `/plugin` or from `/plugin uninstall`. **Disable for me** writes `false` for the plugin in your `.claude/settings.local.json` and leaves it installed for the project. **Uninstall for everyone** removes the plugin from the shared `.claude/settings.json`.